**The generic `ToolUseBlock` (Claude Messages API)**

`ToolUseBlock` is the generic tool-use object in the Claude Messages API. It has `type: "tool_use"`, an `id` string, an `input` map and a `name` string of at least one character. Its `caller`, which identifies the party that invoked the tool, defaults to `{"type":"direct"}`. An optional, nullable `toolset_name` gives the toolset family for a toolset member's tool_use. That value must be 1 to 64 characters long and match `^[a-zA-Z0-9_-]+$`.

```
caller default: {"type":"direct"}
toolset_name pattern: ^[a-zA-Z0-9_-]+$
```